**First day with Claude Managed Agents here. What do I pass when creating a vault in Ruby, and what should the returned ID look like so I know it worked?**

A vault is the container that holds credentials for sessions, and `client.beta.vaults.create` makes one. It accepts a `display_name:`, such as `"Alice"`, and a `metadata:` hash, such as `{external_user_id: "usr_abc123"}`, which can record your own identifier for that user. The call returns a vault object whose `id` looks like `"vlt_01ABC..."`. That ID is what you later use to add credentials to the vault and to attach it to a session with `vault_ids:`.

```ruby
vault = client.beta.vaults.create(
  display_name: "Alice",
  metadata: {external_user_id: "usr_abc123"}
)
puts vault.id # "vlt_01ABC..."
```